**Which call owns `mcp_servers` and `skills` in Claude Managed Agents? And can `model` go on the session, since that's what actually runs?**

All of them belong to the agent. `model`, `system`, `tools`, `mcp_servers` and `skills` are fields of `agents.create()` (`POST /v1/agents`), the call that saves the reusable configuration. Don't pass `model`, `system` or `tools` as top-level fields to `sessions.create()`. A session gets them by referencing the agent through its `agent` field, for example `agent: "agent_abc123"`.

When a single session needs different values, such as another model for one run, Managed Agents (beta) lets you override the agent configuration for that session. That override is the supported route, and top-level fields on the session call are not. For a lasting change, update the agent itself.